To hunt for accidental rewrites of chat history, a developer on a wedding-planning assistant has started hand-comparing consecutive request logs. It is slow work, and any alternative must not change what Claude Haiku 5.5 receives in production.

The Claude API can do the detection itself. Preserved thinking compares each replayed `thinking` block with the conversation that produced it. If the app sends the preserved-thinking header alone, leaving the `drop_block`/`error` field unset, requests with edited history get `thinking_mismatch_allowed` entries. Logging them finds the edits while the model's input stays the same.

Two limits apply. The entries are a lower bound on what `drop_block` would remove. And this record-only pass does not work where the check is enforced by default (the 5.6 models, Claude Fable 5.2, Claude Mythos 5.2, and Claude Mythos 5.1 on the Claude API, Vertex and Foundry), since those requests still get a 400.